With a month of request logs open, the developer of a podcast-editing assistant wants one rule for how long the Claude API should keep the show's style guide stored between calls.

Claude prompt caching offers two lifetimes (TTLs) for a cached prefix, and the deciding number is the time from the start of one request to the start of the next request that shares the prefix:

- Under 5 minutes: the default 5-minute TTL, since each request refreshes it.
- 5-60 minutes: the 1-hour TTL. Claude Fable 5.2, Claude Fable 5.1 and their Mythos counterparts usually do better on the 5-minute TTL with a keep-alive, which is the previous request re-sent with `max_tokens: 0`.
- Over an hour: neither TTL helps directly, so re-warm on a schedule or accept the miss.

```json
"cache_control": {"type": "ephemeral"}              // 5-minute TTL (default)
"cache_control": {"type": "ephemeral", "ttl": "1h"} // 1-hour TTL
```